# Will sending the bytes reveal more classifications?

A dairy cooperative blocks pricing sheets that carry one Microsoft Purview label. A new developer notices that every request says the document wasn't included and asks to have it sent, assuming the label check is half blind.

It isn't needed for this rule. In an Inference hooks file frame (Claude Enterprise only; file checks are in beta), `sensitivity_labels` doesn't depend on whether `content` holds the file. When `content.type` is `not_sent`, the AI security server decides from the rest of the frame, by its own policy:

```python
PRICING = "33333333-3333-3333-3333-333333333333"

result = frame["file"]["sensitivity_labels"]
ids = {label["label_id"] for label in result.get("labels", [])}
verdict = {"action": "deny" if PRICING in ids else "allow"}
```

This Python rule allows files whose result is `unreadable` or `not_checked`, so the cooperative should choose those verdicts deliberately. Anyone who can edit a sheet can also change or remove its label.